A logistics coordinator needs each parcel's due date one week out and the number of days between two dates. Her query worked on the old warehouse and has to be rewritten for the new one. The sql-queries skill in Anthropic's Data Analyst plugin (knowledge-work-plugins repository) shows that date arithmetic changes with the dialect. PostgreSQL adds an interval directly. Snowflake and Redshift call functions that take the unit first and the start date before the end date. BigQuery's difference functions put the end value first and the unit last, so copying the Snowflake argument order into BigQuery is wrong.

```sql
-- PostgreSQL
date_column + INTERVAL '7 days'

-- Snowflake and Redshift
DATEADD(day, 7, date_column)
DATEDIFF(day, start_date, end_date)

-- BigQuery
DATE_ADD(date_column, INTERVAL 7 DAY)
DATE_SUB(date_column, INTERVAL 1 MONTH)
DATE_DIFF(end_date, start_date, DAY)
TIMESTAMP_DIFF(end_ts, start_ts, HOUR)
```